**The Meetings reference in the Zoom plugin for Claude**

Anthropic's GitHub repository anthropics/knowledge-work-plugins contains a partner-built Zoom plugin, a Claude plugin for planning, building and debugging Zoom integrations. Inside its rest-api skill sits a reference file, `partner-built/zoom-plugin/skills/rest-api/references/meetings.md`, titled "Zoom Meetings API". The file calls itself the authoritative endpoint inventory for Meetings and says that it mirrors the official Zoom API Hub OpenAPI document for that product area. Its methods and paths are generated from the `paths` object of that document.

Two addresses anchor the file. The canonical OpenAPI JSON is published at https://developers.zoom.us/api-hub/meetings/methods/endpoints.json, and the base URL for the API is `https://api.zoom.us/v2`. For authentication details, the file points to a neighbouring document, `authentication.md`.

By its own count, the inventory covers 183 endpoint operations across 128 path templates. An operation is one HTTP method on one path, and a path template is a path that may contain placeholders such as `{meetingId}`, so one template can carry several operations. The operations are grouped under 19 tags. Webinars is the biggest group with 53 operations. Reports follows with 23 and Cloud Recording with 17. Devices and Meetings have 13 each, and Invitation & Registration has 10.

The file also sets limits on its own role. It is meant for endpoint discovery and inventory. The skill's `../examples/` folder serves a different purpose: it shows orchestration patterns, and it should not be treated as the canonical authority on path names. A developer who needs the exact spelling of a path looks it up in `meetings.md`.